**One federation rule for current and future workspaces**

An organization that keeps adding workspaces can have a single Claude API federation rule cover all of them, the existing ones and any created later. In this mode a non-empty `workspace_ids` list on the rule does not narrow anything, since token exchange disregards it. To turn the behavior on, send `applies_to_all_workspaces` with the value true in the body of the beta request `POST /v1/organizations/federation_rules`.